**Troubleshooting Sign in with Claude (beta): missing dialogs and blocked users**

Sign in with Claude lets people log in to a developer's connector, app or website with a Claude account. The entries below cover cases where the option is absent or a person can't get through.

**Nobody sees "Continue with Claude" when adding the connector.**
That dialog box is meant to appear in Claude when someone adds a connector from its listing or from a suggestion in a chat. It is off for a listing until the developer asks Anthropic to enable it, so check whether that request was made.

**The dialog box is enabled, but some people report never seeing it.**
This is expected. Members of Claude Enterprise organizations and people on the Claude mobile apps are among those who are never shown it.

**The team's testers sign in, but outsiders can't.**
The OAuth app may still be in testing, the state in which every new app starts and which admits only test users. Publish the app so that Anthropic can review it.

**A user without a Claude organization is stuck.**
When a sign-in requests just the account identifier, email address and name, no Claude organization is needed, with one exception: an app limited to the developer's own organization. Check whether that limit applies.

**A returning user who registered with Claude can no longer get in.**
Some people in Claude Enterprise organizations can't sign in with Claude, and an earlier sign-up through Claude doesn't change that. Direct the person to another login method, which every account should have.